At a medical-equipment supplier, Lena gave the field sales group its own Claude Desktop rules months ago and copied the Salesforce settings into them. She has now updated the organization's main Salesforce entries to leave Salesforce's beta, and she wonders whether the job is finished.

One place remains. Moving Claude Desktop off the beta covers every copy of the plugin marketplace entry and the managed MCP server entry, including copies in a group's permission policy. Lena opens the field sales group's policy and applies the same current values there. The marketplace entry uses repo `salesforce/salesforce-skills` with ref `claude-prod-ga`. The server entry uses the name `salesforce`, the production URL `https://api.salesforce.com/platform/mcp/v1/platform/headless` and the new Consumer Key as client ID.

A copy whose URL still ends in `headless-360` points at the beta server, which Salesforce retires on March 8, 2027.